# How to resolve Python and esptool PATH problems on Windows for m5-onboard

The m5-onboard skill in the cwc-makers plugin flashes M5Stack ESP32 devices using esptool, which is installed through pip. On Windows, trouble tends to come from PATH, the list of directories searched for executables.

**Step 1: Know where esptool landed.** The command `pip install --user esptool` writes the executable to `%APPDATA%\Python\Python3XX\Scripts\`. If PATH lacks that directory, pip warns about it and nothing else picks up the install.

**Step 2: Decide whether a fix is needed.** Inside the skill, none is required. Its `detect.py` script looks in that Scripts directory itself as a backstop, so onboarding works with PATH left as it is. A fix matters when esptool is invoked outside the skill, or when other tools report "esptool not found".

**Step 3: Choose one of three remedies.**

- Run the Python installer again and tick "Add Python to PATH".
- Open System Properties → Environment Variables and add `%APPDATA%\Python\Python3XX\Scripts` to PATH.
- Invoke esptool as a module, which always works regardless of PATH:

```
python -m esptool ...
```

**Step 4: Check which Python is installed.** Newer Windows 11 machines may come with Python pre-installed through the Microsoft Store. The skill says that this version works but has quirky PATH behavior. It lives under `%LOCALAPPDATA%\Packages\PythonSoftwareFoundation.Python.*\`, a location that `detect.py` also checks. Where there is a choice, the skill regards the winget version as more predictable:

```
winget install Python.Python.3.13
```